`anthropic-java-aws` is the Anthropic Java SDK artifact for Claude Platform on AWS, and `anthropic-java-google-cloud` is the artifact for Claude Models on Google Cloud (Anthropic managed). The Google Cloud one is in beta. Neither is another name for `anthropic-java-bedrock` or `anthropic-java-vertex`, which are distinct artifacts in the same family. Each is installed beside `anthropic-java` at the same version.